A weather tool keeps no state on the server, which makes it an ephemeral tool in Model Context Protocol (MCP) terms, and it may run without any database. If it asks the user a question through elicitation and the reply reaches a different instance than the tool call did, one remedy is to deploy PostgreSQL, Redis or DynamoDB for all instances to share. MCP proposal SEP-2322 (created 2026-02-03, status Final) names this remedy the shared persistent storage layer and rates its cost as extremely high, especially for tools of this kind.